**Q: My understanding is that Anthropic's `k12-lesson-differentiation` skill keeps the same reading text for every level unless I say otherwise. Correct?**

Yes. The skill's English language arts (ELA) reference lists defaults that Claude is told to apply silently when the teacher hasn't specified them, and one is the same grade-level text across all tiers, "never substituted." A tier is one proficiency-level version of the lesson, and the default tiers are below, at and above grade level. The default scope is the full lesson, meaning all phases plus the exit ticket. So a request with no other instructions calls for three versions of the whole lesson, all built on one shared text.